**Isn't the Access Transparency log just hashes? Why does reading it need the same scope as the Activity Feed?**

It holds more than hashes. Entry bundles, which the Compliance API serves at `GET /v1/compliance/transparency_log/tile/entries/{index}`, contain event plaintext. Each entry is the canonical bytes of an Access Transparency event, the standardized serialization that forms the event's leaf in the log.

Because readable event content is exposed this way, the Activity Feed's scope is required across the entire transparency log surface, hash tiles and proofs included. To read the log, which is in beta, use the key and scope you already use for the Activity Feed.